**Troubleshooting the Claude Cookbook Pinecone RAG notebook (Python, February 2024)**

This notebook builds retrieval-augmented generation (RAG): Voyage AI embeds text into vectors, a Pinecone index stores them, and Claude answers from what is retrieved.

**"I have a Claude key. Is that enough?"**
No. Three keys are required: `ANTHROPIC_API_KEY` for Claude, `PINECONE_API_KEY` for Pinecone and `VOYAGE_API_KEY` for Voyage AI. The Pinecone and Voyage keys are free. Check also that the libraries were installed:

```python
%pip install anthropic datasets pinecone-client voyageai
```

**"My index statistics show zero vectors."**
Straight after creation this is the expected result. `index.describe_index_stats()` reports `total_vector_count` as 0 for a new index because no vectors have been added.

**"I am unsure what dimension to give the index."**
The value comes from the embedding model. The notebook embeds with `voyage-2`, whose embeddings have 1024 dimensions, so its `amazon-products` index uses that number. In this call `pc` is the Pinecone client and `spec` holds the cloud and region:

```python
index_name = "amazon-products"
pc.create_index(index_name, dimension=1024, metric="dotproduct", spec=spec)
```

**"Embedding stops with a Voyage `RateLimitError`."**
When the notebook was published, Voyage allowed 300 requests per minute. The remedy used is to wrap each batch call on the Voyage client `vo` in a loop that waits five seconds after a failure and tries again until the call succeeds:

```python
from time import sleep

done = False
while not done:
    try:
        res = vo.embed(descriptions_batch, model="voyage-2", input_type="document")
        done = True
    except Exception:
        sleep(5)
```